**Q: Controls for a Binder Gauntlet panel: same seeds and settings as the designs, no shortcuts. Correct?**

Correct. Anthropic's Binder Gauntlet back-tests page (binder-gauntlet/backtests.md in anthropics/life-sciences) says control sequences, meaning the known binders and presumed non-binders, must go through the screen your design session used for its panel, unchanged. That covers the programs, settings, construct, alignment, seeds and best-of-n rule. On the PD-L1 sample target, for instance, the rule was five seeds per program with the best seed kept. Report the results per program and combined, beside the range of your own panel, in the table format of Part 3 of the rubric (`rubric.md`).